**Bringing a PowerShell script home from a remote machine**

A support technician had Claude write a PowerShell cleanup script during a session on a remote server. He wants the file on his laptop, and until now he has copied its text and pasted it into an editor.

The setting involved is `remoteFileDownloads`. For third-party (3P) deployments, Claude Desktop v19.28495.1 (2026-12-15) changed its value `all` so that it also lets people save script files such as `.js`, `.ps1`, and `.bat` from SSH hosts and WSL. Where `remoteFileDownloads` is `all`, he can save the `.ps1` file directly.

The value has a limit despite its name: programs and installers such as `.exe` are still refused. An administrator who had already set `all` should know that it now includes scripts.